Events of type `anthropic_access` log only what people at Anthropic do. Access Transparency, available to eligible Claude Platform customers, writes one to the Compliance API Activity Feed each time an Anthropic employee views covered prompt or response content. Anthropic's automated safety systems and classifiers keep processing that content in normal operation, and their work generates no `anthropic_access` event. If a classifier processes a request and a human reviewer later opens the content, the reviewer's view is what gets recorded.